An editor agent at a sports news site should pass fact-finding to a researcher agent that already exists. The developer also wants multistep workflow runs to be able to use that researcher, and needs to know where each permission is written.

For Claude Managed Agents in the Anthropic Terraform provider, two lists in the `multiagent_20261001` settings handle this. `subagents.enabled.predefined_agents` names the agents that the editor can delegate to. `workflows.enabled.predefined_agents` names the agents that a workflow can use. They share one shape, set on the editor's `anthropic_beta_agent` resource, which calls a beta API:

```hcl
multiagent = {
  multiagent_20261001 = {
    subagents = { enabled = { predefined_agents = [
      { agent = { id = anthropic_beta_agent.researcher.id, version = anthropic_beta_agent.researcher.version } }
    ] } }
    workflows = { enabled = { predefined_agents = [
      { agent = { id = anthropic_beta_agent.researcher.id, version = anthropic_beta_agent.researcher.version } }
    ] } }
  }
}
```

Entries written this way track the researcher, so an apply that changes the researcher also updates the lists.